**Q: My teammate swears Claude Haiku 3.5 was text-only and we'd have needed a bigger model for our screenshot triage prototype. Right?**

Your teammate is remembering an earlier state of the model. On February 24, 2025, Anthropic added vision support to Claude Haiku 3.5, which enabled it to analyze images. A prototype built after that date could have sent screenshots to Claude Haiku 3.5 instead of moving to another model for that reason alone. Three days later, on February 27, 2025, the Messages API also gained URL source blocks, so images could be referenced directly through a URL rather than base64-encoded.